The `file:` parameter of `anthropic.files.upload` isn't limited to paths. In the Anthropic Ruby SDK it also accepts raw file contents, such as the result of `File.read`, or a `StringIO`. For control over the file name, the content type or both, the contents go inside an `Anthropic::FilePart`.

```ruby
anthropic = Anthropic::Client.new

# Contents passed directly:
file_metadata = anthropic.files.upload(file: File.read("/path/to/file"))

# Contents with a chosen name and type:
file = Anthropic::FilePart.new(File.read("/path/to/file"), filename: "/path/to/file", content_type: "...")
file_metadata = anthropic.files.upload(file: file)
```